**Matching your processor to the right download**

A Windows 10 computer with an ARM64 chip needs its own file: the dedicated ARM64 installer for the Claude desktop app. ARM64 on Windows 11 does not, and neither does an x64 processor, because the regular Windows download covers them. Mac owners have no choice to make between chip types, since Intel and Apple Silicon machines share a single universal build of the Claude desktop app, the app that offers Claude Code through its Code tab.